**Comparison: Claude Code's hosted offering and self-hosted environments**

Anthropic's announcement of Aug 6, 2026, titled "Run Claude Code sessions on your own compute," introduced self-hosted environments in public beta. The term refers to compute that an organization supplies itself for running Claude Code sessions, as an alternative to the hosted offering, in which sessions run on Anthropic's infrastructure.

| | Hosted offering | Self-hosted environments |
|---|---|---|
| Whose infrastructure runs the session | Anthropic's | The organization's own |
| What the organization operates | Nothing to run or maintain | Setup and upkeep, owned by a team |
| Anthropic's guidance | Still recommended for most enterprises | For teams whose network, tooling, or compliance requirements call for it |

The announcement did not present self-hosting as a replacement. Anthropic wrote, "For most enterprises we still recommend the hosted offering," and tied that advice to the fact that the hosted route gives the customer nothing to operate or keep up.

An organization that chooses to use its own compute starts in admin settings. Opening **Manage self-hosted environments** there is how Claude Code self-hosted environments are set up.